Java developers who keep a list of dependency licenses do not need to work out which Claude SDK artifacts switch from MIT to Apache 2.0 with API version `2026-10-21`, because none is left out. Update the entry for each one you upgrade: the relicensing in the Claude Java SDK applies to all artifacts under `com.anthropic`.